**`cma-dispatcher` and volume deletion times**

`cma-dispatcher` is the deployment that gives each session its sandbox pod in self-hosted Claude Managed Agents on Kubernetes, and it also removes `/workspace` volumes. Usual timings depend on how the session ended:

- Archived: within about 5 minutes. Archive only after the session's turn ends.
- Ended by an error: within about 5 minutes.
- Deleted: within 20 minutes.

Cleanup stops entirely in two conditions. No volume is freed while the dispatcher can't reach the server, or while the server refuses the dispatcher's environment key.